Months of planning for a documentary are already stored in a film producer's xTiles account. She has little interest in making anything new today. Her question is whether existing material can be located and read from within a Claude conversation.

The xTiles plugin for Claude includes eight tools for finding and reading xTiles content. Two of them locate projects: `xtiles_list_projects` and `xtiles_search_projects`. The remaining six retrieve something:

- `xtiles_get_project_content`
- `xtiles_get_view_content`
- `xtiles_get_view_content_with_project`
- `xtiles_get_collection_content`
- `xtiles_get_planner_content`
- `xtiles_get_page_layout`

Their names refer to projects, views, collections, planners and page layouts. The plugin's Claude marketplace listing also says that any xTiles project can be pulled back into the chat with its current state. She installs it with "Add to Claude" at claude.com/marketplace/plugins/xtiles.